The `risk-assessment` skill in Anthropic's Operations plugin (repository anthropics/knowledge-work-plugins) lists four trigger phrases in its description: "what are the risks", "risk assessment", "risk register" and "what could go wrong". A trigger is the wording or situation that signals the skill should be used. The description also names a situational trigger: the skill applies when the user is evaluating risks associated with a project, vendor, process, or decision.